**The pre-commit check stopped running after a settings cleanup**

Mei, a mobile developer, had a project skill named `verify` that Claude ran before committing. After she tidied her configuration, Claude Code began committing without it, although the file had not moved.

Two changes remove that behavior. In Claude Code v2.1.286 or later, Claude is told to run a `verify` or `simplify` skill from the enterprise, personal or project location before each commit, apart from changes to docs or tests. Claude does not get the instruction in either of these cases:

- Claude is stopped from invoking the skill, for example with this frontmatter line:

```yaml
disable-model-invocation: true
```

- The `includeGitInstructions` setting is turned off. This also removes the rest of the built-in commit and PR instructions.

Mei finds the line in her `SKILL.md` and deletes it. The conditions are those in place at the start of a session, so she opens a new one.